Claude Code charges by API token consumption, so the amount spent follows the number of tokens that the work uses. No single per-developer figure applies to everyone. Costs vary widely with the model selected, the size of the codebase, and usage patterns such as running multiple instances or using automation. Pricing for the subscription plans (Pro, Max, Ultra, Team and Enterprise) is published separately at claude.com/pricing.